Options called debug, compat, legacy, performance or test frequently turn out to be security-relevant once their effect on the code is examined. The test ignores the label and asks whether the option's internal variable can influence a location where a security check executes: by feeding data the check consumes, by gating initialization it depends on, or by appearing in a guard on the path to enforcement. A rationale is written down per option, and exclusions are recorded as well. This classification by read site is part of step 3 in the configuration interaction audit of the Claude Security plugin for Claude Code.